**Worked example: comparing sensitive-data coverage among Claude Compliance API integrations**

A security analyst at a Claude Enterprise organization is comparing four vendors that connect through the Claude Compliance API, the interface that lets outside platforms monitor Claude activity. The analyst asks the same two questions of each: what does it examine, and what does it do with the result?

| Integration | What it examines | What it does |
|---|---|---|
| Sentra | Projects, chats, prompts, and files | Discovers sensitive data, identifies exposure risks, and extends data security and compliance controls to AI environments |
| Proofpoint | Prompts, responses, and files | Protects sensitive data with DLP (data loss prevention), AI-aware classifiers, and Insider Threat signals |
| SentinelOne | Every prompt and response | Prompt Security scans against the organization's policies and flags violations in real time |
| Radware Agentic AI Protection | Claude Enterprise chat interactions | Finds sensitive-data exposure, OWASP LLM and agentic AI violations, and other agentic security threats |

Next, the analyst records what three of the vendors add beyond scanning. Proofpoint captures and retains activity for eDiscovery, supervision, and compliance, using controls consistent with those on the rest of the tech stack. SentinelOne's Singularity AI SIEM, a security information and event management product, correlates Claude activity with other security telemetry for faster investigation, detection, and response. Radware helps teams evaluate posture across agents and tools and decide which risks come first.

One condition shapes the comparison. Conversation content is available through the Compliance API on Claude Enterprise. A Claude Platform customer gets activity feed events, and prompts and model responses are not available there.